The extra round trip is the minimum latency cost of any tool call that Claude makes through the Claude API: the model requests an operation, the operation runs, and its result goes back before the model continues. Every call adds at least one such trip. On a lightweight task whose response is trivial, this overhead can be larger than the work being done. When tool-calling latency would dominate the response in that way, tool use does not fit and the tool should be left out.